**How long can an event stay Pending in `axt-verify run` before it counts against us?**

Up to 24 hours. Pending means the event's index in the Access Transparency transparency log (in beta) lies beyond the most recently published checkpoint, the signed statement covering the log's entries so far. For a short while after an event appears, that is normal.

`axt-verify run` records the pending event and doesn't fail on it right away. A later run verifies it once a checkpoint covers its index. If coverage takes longer than 24 hours, the event is failed, which ends the run with exit status `1`, a verification failure.